An on-call engineer, Aisha, has been checking her self-hosted Agent Proxy by looking for its process in a shell script. Now that three copies run behind a load balancer, she needs a better signal for which ones should get traffic.

The proxy's health listener (`SELF_HOSTED_AGENT_PROXY_HEALTH_ADDR`, default `:8081`) offers two plain HTTP endpoints. `GET /healthz` returns 200 as long as the process is running, which replaces her script. `GET /readyz` returns 200 once Anthropic has accepted a heartbeat from the proxy.

With several copies, Aisha configures the load balancer to remove any copy whose `/readyz` answers 503. The advice differs for a deployment with just one copy. That copy should stay in the load balancer even when `/readyz` answers 503, since it continues accepting connections until shutdown.